The head of internal tools at a retailer is deciding whether to ask for a shared catalog of what employees build with Claude. She wants to hear from a company that has already tried one.

Klaviyo has commented on Explore, the page in Claude where coworkers find shared artifacts (things made by describing them to Claude). Kyle Jiang, Lead AI Architect, AI Apps & Platform at Klaviyo, said in Anthropic's December 2026 announcement: "Explore has meaningfully helped us search and manage artifacts across the enterprise. Klaviyos can now easily find useful dashboards and custom tools created by other teams and build their own versions instead of starting from scratch."

Jiang's account covers searching and managing artifacts company-wide, and reusing other teams' work. If her company is on Enterprise, an owner must turn Explore on in organization settings before she can try it.